To capture a whole trial in 3-5 sentences, Claude is told to state why the study is being run, who is enrolled, what intervention(s) they receive, what the comparator is (only if applicable), what the primary outcome is, and what hypothesis is being tested. That short summary fills the Study Description row of the protocol Synopsis in Anthropic's clinical-trial-protocol skill, which lives in the anthropics/healthcare repository on GitHub.